Why would a Console Admin API key that reads the Activity Feed without trouble get a 403 `permission_error` when it asks the Claude Compliance API for roles or groups? Keys from the Admin keys page in the Claude Console cannot hold the scope for organization metadata. The organizations, effective-settings and Security posture endpoints reject such a key too. All of these endpoints accept `read:org_audit` as an alternative, but the fix is to create a Compliance Access Key and select the organization data scope, `read:compliance_org_data`.